A fundamental change in the way organizations build, maintain and evolve their software systems is a larger undertaking than migrating code between programming languages. Anthropic applies the broader description to agentic code modernization, the practice of modernizing software with agentic coding tools. According to the company's Code Modernization Playbook, simple language migration does not capture the full scope of the term.